**We have to ship a change to our MCP tunnel today (Claude Enterprise, Helm install), but Helm keeps stopping on `chart reference digest mismatch`. Our version and digest match our records. Any way through?**

There is one for urgent changes. Delete the `:<chart-version>` part from the chart address in your Helm command, and leave in place the digest that you verified earlier. Keep that verified digest exactly as it is: the digest printed in the error comes from the registry and may belong to a replaced chart. Since your version and digest are both correct, also report the mismatch to your Anthropic account team. Dropping the version is a way to make the change in the meantime.